Identity profiles for @Claude only add capabilities, according to the `config-guide` skill of the `claude-tag-troubleshoot` plugin. A profile is a named, reusable policy bundle that can be bound to the organization, a workspace agent scope or a channel agent scope. Binding a profile to a channel agent scope cannot remove something that an org-level profile already granted.